**Incident review: a Claude Managed Agents release-notes job produced nothing**

*What happened.* A team ran a shell script against Claude Managed Agents (beta, raw HTTP with curl) to draft release notes overnight. The agent used the model `claude-opus-5-6`, and its toolset had `"permission_policy": { "type": "auto" }`. In the morning there was no draft.

*Finding.* The session's events included an `agent.tool_use` event with `"evaluated_permission": "ask"`. That value marks a paused call, whether it appears on `agent.tool_use`, `agent.mcp_tool_use` or `agent.custom_tool_use`, and the call stays paused until the client posts a `user.tool_confirmation` event for it. The script had no code to send one.

*Cause.* The author expected pauses only under the `always_ask` policy. The `auto` policy also yields `ask` whenever it reaches no determination.

*Rejected fix.* One proposal was to approve every paused call. A client should never answer `allow` to every paused call. The choice belongs to a person or to a rule that the developer writes, and a run that nobody watches should answer `deny`.

*Adopted fix.* The script now copies the paused event's `id` into `tool_use_id` and sets `result`, whose two values are `allow` and `deny`, to `deny`:

```bash
HEADERS=(
  -H "Content-Type: application/json"
  -H "x-api-key: $ANTHROPIC_API_KEY"
  -H "anthropic-version: 2026-10-21"
  -H "anthropic-beta: managed-agents-2026-04-01"
)

curl -X POST https://api.anthropic.com/v1/sessions/$SESSION_ID/events \
  "${HEADERS[@]}" \
  -d '{
    "events": [
      {
        "type": "user.tool_confirmation",
        "tool_use_id": "sevt_abc123",
        "result": "deny"
      }
    ]
  }'
```

Here `sevt_abc123` stands for the `id` of the paused tool-use event.